# Worked Example: Reading a Claude Code Slash Command File

The command-development skill in the plugin-dev toolkit for Claude Code gives this template for a slash command file:

```markdown
---
description: Brief description
argument-hint: [arg1] [arg2]
allowed-tools: Read, Bash(git:*)
---

Command prompt content with:
- Arguments: $1, $2, or $ARGUMENTS
- Files: @path/to/file
- Bash: !`command here`
```

**The overall shape.** The file is Markdown. Everything between the two `---` lines is YAML frontmatter, which holds the command's configuration fields and which a command may omit. The text after the second `---` is the prompt content.

**The frontmatter, line by line.** The `description` field supplies the brief text for /help; the skill's sample value is `"Review code for issues"`. Next, `argument-hint` documents the arguments. The template uses the placeholders `[arg1] [arg2]`, and a more concrete example from the skill is `[pr-number] [priority]`. The third line, `allowed-tools`, restricts tool access, here to `Read, Bash(git:*)`.

**The prompt content, line by line.** The first bullet shows the two ways to use arguments. A numbered placeholder such as `$1` or `$2` refers to one argument by its position, whereas `$ARGUMENTS` delivers every argument together as one string. The second bullet is a file reference: writing `@` before a path, as in `@path/to/file`, includes that file's contents. In the last bullet, an exclamation mark precedes a command wrapped in backticks, which executes the bash command and includes its output.

**Combining the pieces.** One of the skill's patterns joins an argument with a file reference in the prompt line `Generate documentation for @$1`, with `argument-hint: [file-path]` documenting that the first argument is a file path.